Claude Fable 5.2 alone outscored Claude Fable 5.1 alone at each effort level on Anthropic's internal defect-search benchmark, and it cost less each time. At `low` effort, Claude Fable 5.2 was 3.6 points higher for 32% less. At `medium`, the gap was 3.8 points for 37% less. At `high`, it led by 6.1 points while costing 21% less.